**Feeding mixed tool outcomes back to Claude, turn after turn**

Suppose a Claude API response requests two tools, and one succeeds while the other fails. The application answers both, collecting a `tool_result` for every `tool_use` block of `response.content` in a list called `tool_results`. Two entries then join the `messages` history: Claude's own content under the assistant role, and a single user message holding the entire list. The next request reuses the unchanged `tools` array. In Python:

```python
messages.append({"role": "assistant", "content": response.content})
messages.append({"role": "user", "content": tool_results})

response = client.messages.create(
    model="claude-opus-5-6",
    max_tokens=1024,
    tools=tools,
    messages=messages,
)
```

These steps form the body of the hand-written agentic loop, which repeats under `while response.stop_reason == "tool_use"`.